**Why a third correction rarely helps in Claude Code**

After two unsuccessful fixes to the same problem, the session's history contains both failures, and Claude rereads them as the conversation continues. A third try in that conversation mainly makes it longer. What works better nearly every time is a fresh start with a single rewritten prompt that includes the lessons from the first two rounds. The Claude Code command for that fresh start is `/clear`.